A developer running mostly coding or write-task workloads on Claude Haiku 4.5, with the beta advisor tool letting it consult a stronger model, has a second prompt option. Anthropic's standard suggestion is a timing block followed by an advice-handling block in the executor's system prompt. For this kind of workload, remove both and substitute Anthropic's alternative advisor system prompt for Haiku on coding workloads, which is a replacement and not an addition.